**Design note: network and host identity for Claude Code self-hosted runners**

Claude Code self-hosted environments (public beta on Team and Enterprise plans) run model-directed code on runners inside our network. This note records how we separate sessions from the network and from the host's cloud identity.

*Egress.* Outbound traffic from runner and session containers is default-deny, enforced at our own network boundary, in every environment.

*Namespaces.* Each runner container has its own network namespace. It therefore shares no loopback address with the host or with other containers.

*Host identity.* The instance profile or node service account on a runner host carries only the permissions the runner needs. Sessions obtain credentials through the wrapper script instead of inheriting the host's.

*Metadata endpoint.* Keeping sessions off the host identity requires cutting their access to the cloud metadata endpoint. Subnet-level egress policies don't intercept link-local metadata traffic, so the block has to be in the container itself. The available measures are:

- IMDSv2 with a hop limit of one
- GKE Workload Identity with metadata concealment
- An explicit deny for `169.254.169.254` in the session container's network namespace

*Consequence for our own scripts.* The wrapper script and lifecycle hooks share the session's container, so they lose metadata access as well. They have two routes to credentials. One is a token exchange against our own token service, authenticated with the session JWT and carried over allowlisted egress. The other is a file-based web identity, for example IAM Roles for Service Accounts (IRSA) on Amazon EKS. If the runners sit behind a self-hosted Agent Proxy, the session JWT exchange requires a runner that registers directly.